Halfway through preparing a trust's review, an associate named Priyanka gets a note from the lead advisor: the trustees are curious how the portfolio would look with more money in private companies. She types, "what if we added 10% private equity?"

Priyanka is working with the alts-brief skill from Claude for Financial Advisors, an Anthropic plugin for Claude Cowork. Allocation simulations, meaning models of how a portfolio would change under a different mix, are out of scope for it. For a question like hers, the skill tells Claude to say that scenario modeling is outside this brief. What the brief does carry is the present picture: the trust's alternative investments beside the liquid book, and the alts percentage against the target in the investment policy statement (IPS). Priyanka can show the trustees where the allocation stands, but the brief holds no hypothetical version of it.